`max_tokens` is the request parameter that the Claude Cookbook guide "Summarization with Claude" (published August 7, 2024) recommends tuning to improve summaries. The guide adds a warning that sampling parameters such as `temperature` are not supported on current Claude models. Its Python call for generating a legal summary sets `max_tokens` and passes no `temperature`:

```python
response = client.messages.create(
    model="claude-sonnet-5-5",
    max_tokens=8192,
    messages=[{"role": "user", "content": prompt}],
    stop_sequences=["</summary>"],
)
```